Anthropic's icd10-cm-skill, in the Claude for Healthcare plugin, lists external-cause codes among the things to leave off an outpatient claim. These ICD-10-CM codes, in the range V00–Y99, record how an injury happened. The skill says outpatient claims rarely carry them and most payers don't require them, since the injury code itself carries the claim. They are to be included only when the setting or payer specifically requires external-cause reporting.